**Is there a way to get my Zoom and Google Meet transcripts into Claude without copying and pasting them?**

Tactiq, a plugin listed in the Claude marketplace, is meant for that. Its listing says that it lets you search, read and summarise meeting transcripts and summaries directly from Claude. Three meeting platforms are named as covered: Google Meet, Zoom and Microsoft Teams. Both of the services you mention are on that list, and Teams calls are included too. The Tactiq marketplace page carries an "Add to Claude" link.